**I usually fake extra test accounts with plus-addressing. Can I fill the tester list for Sign in with Claude with variants of my own email?**

Those variants won't match your account. On a Sign in with Claude app (beta), each entry under **Test users** must be exactly the email address of the Claude account, with letter case as the only thing ignored. `name+test@example.com` and `name@example.com` are different addresses, so listing the first doesn't admit the account that uses the second.

The list also holds at most 10 people, so use the slots for real Claude account addresses. Add them on the app's **Settings** tab in the Claude Console with **Add**, and then click **Save changes**.